A small business owner who wants an offer letter set up in DocuSign without clicking through DocuSign by hand can have Claude in Chrome drive the interface instead. That routing is Phase 6 of job-post-builder, a skill in Anthropic's Small Business plugin (repository anthropics/knowledge-work-plugins). The step is conditional on a choice made at the start: unless the user picked DocuSign in Phase 1, it does not run.